A help desk manager spends mornings releasing ordinary emails that a filter wrongly marked as dangerous. He worries that loosening a filter always lets more real attacks in. Anthropic's case study on the phishing-defense company Doppel reports a result in which both sides held. With Claude, Doppel cut legitimate emails flagged as malicious by about 68%, with no dip in malicious recall, the share of truly malicious emails that get caught. The case study also says that accuracy on Doppel's sealed holdout set rose from about 90% to 97%, as of December 2026. The sealed holdout is a set of examples that models are never tuned against, so a change that merely fits the examples it was shown appears there as a regression.